**Getting a readable name in the sandbox instead of an ID**

*My attachment in a Claude Managed Agents session is named after its file ID. I'd like it at something like reports/q3.csv. Possible?*

Yes, set `mount_path` on the file resource. You are seeing the default: with no `mount_path`, the file lands at `/mnt/session/uploads/<file_id>`. When you supply one, write it as an absolute path, and remember that the platform roots it under `/mnt/session/uploads/`:

```ts
{ type: "file", file_id: file.id, mount_path: "/reports/q3.csv" }
```

That entry places the file at `/mnt/session/uploads/reports/q3.csv`. The `reports` folder doesn't need to exist beforehand, because parent directories are created automatically. The same rule turns `/data.csv` into `/mnt/session/uploads/data.csv`.